**Questions and Answers: Components and Setup of the Couchbase Plugin for Claude**

*How is the Couchbase plugin described in the Claude marketplace?*
Its listing calls it the "Official Couchbase plugin (MCP Server + Skills)." As the parenthesis indicates, the plugin bundles an MCP server together with skills. The server is what grounds the plugin's work in a real Couchbase cluster, and each skill addresses a specific task.

*Where does the Couchbase MCP server run?*
The listing marks the server with the label "Runs on your computer," so it runs on the user's own machine.

*How many skills are included, and what are their names?*
There are four skills:

- `couchbase-data-modeling`
- `couchbase-mcp-setup`
- `couchbase-natural-language-querying`
- `couchbase-query-optimizer`

*Which skill helps with configuring the server?*
Configuration is handled by `couchbase-mcp-setup`, which walks a user through setting up the Couchbase MCP server in their coding agent.

*When is that setup skill meant to be used?*
One stated case is a Couchbase MCP server that has been installed but whose connection fails. The skill's description also names the `CB_*` environment variables, meaning the variables whose names begin with `CB_`. A user who has the server installed and cannot reach the cluster matches the situation that `couchbase-mcp-setup` was written for.